**Q: I control reasoning on the newer Claude models with effort. Can I do the same on Claude Haiku 4.5?**

You can't, because Claude Haiku 4.5 does not support the effort parameter. It doesn't use adaptive thinking either, the mode in which the model decides how much to think and effort steers that decision. Adaptive thinking is what the current lineup uses: Claude Fable 5.2, Claude Opus 5.6, Claude Sonnet 5.6 and Claude Haiku 5.5.

Claude Haiku 4.5 uses manual extended thinking, the mode found on earlier models. You turn it on with `thinking.type: "enabled"` and set the budget yourself with `budget_tokens`. For effort-steered thinking in a Haiku model, look at Claude Haiku 5.5, whose default effort on the Claude API is `medium`.